A `None` in Rust can mean "say nothing about this field" or "send `null` for this field", and a Claude API request has to pick one. The choice matters because `null` often erases a value that was stored earlier. In the beta `anthropic` SDK, write `value.or_unset()` to omit a nullable field on `None`, or `value.or_null()` to transmit `null`, and hand the result to the field's setter. Both methods require this import:

```rust
use anthropic::OptionExt;
```